**Rollout schedule: four stages for adopting Claude's preserved-thinking controls**

Preserved thinking binds each `thinking` block to the system prompt, tools and messages that came before it, so editing earlier history invalidates the reasoning after the edit. Two controls matter for a rollout on the Claude API: a request header, and a request field whose value is `drop_block` (discard the invalid blocks) or `error` (fail the request).

*Stage 0: check the model.* Enforcement is the default on the 5.6 models, Claude Fable 5.2, Claude Mythos 5.2 and, on the Claude API, Vertex and Foundry, Claude Mythos 5.1. A mismatching request to those models receives a 400 even when it carries only the header, so Stage 1 is not silent for them. On other preserved-thinking models, a request without the field can return with nothing dropped and no 400.

*Stage 1: observe production.* Send the header, leave the field unset, and log every `thinking_mismatch_allowed` entry. Each entry points to a history edit, and the model still receives the same input as before.

*Stage 2: replay a test slice.* Set `drop_block` on replayed requests only. The field opts in one request at a time, so live traffic is unaffected. Expect the replay's count to equal or exceed what Stage 1 logged, because those entries are a lower bound on what `drop_block` removes.

*Stage 3: fix, then reconsider the field.* Repair the code that rewrites history and measure again. Until those fixes have landed, the field stays out of production code. Shipped early, it enforces the check on every request carrying it, and all conversations that break today start losing reasoning, or failing, at once.